`Anthropic::BetaFallbackState.new` is called once for each conversation in the Anthropic Ruby SDK. The object it returns supports SDK-side refusal retries (beta), which apply on providers without server-side fallback support and need a client created with `Anthropic::BetaRefusalFallbackMiddleware`. Every `client.beta.messages` call that belongs to the conversation receives the same object through `request_options`.

```ruby
state = Anthropic::BetaFallbackState.new

first = client.beta.messages.create(
  model: model_id, max_tokens: 16000, messages: opening_turn,
  request_options: {fallback_state: state}
)
second = client.beta.messages.create(
  model: model_id, max_tokens: 16000, messages: later_turns,
  request_options: {fallback_state: state}
)
```